**Can Claude actually fix bugs that people report in our team channel, or does it only answer questions?**

It can take a report all the way to a proposed fix. Claude Tag, which puts @Claude in a team channel, needs two things first: it has to be in the engineering channel, and the repository has to be connected. After that, a team member replies to the bug report and asks for a fix. Claude reproduces the bug, finds the cause and opens a draft pull request. It posts its progress in the report's thread while it works. The draft does not go in by itself, because an engineer decides whether it merges.